Get Workspace on Google Cloud (Anthropic managed) retrieves one Workspace through the host `claude.googleapis.com`. The URL includes the Google Cloud project, the location `global` and the segment `claudeOrganization/invoke`, followed by the Claude API path `/v1/organizations/workspaces/$WORKSPACE_ID`. Authentication uses a Bearer token printed by `gcloud auth application-default print-access-token`, and the example also sends `anthropic-version: 2026-10-21`.

```bash
curl https://claude.googleapis.com/v1/projects/$ANTHROPIC_GOOGLE_CLOUD_PROJECT/locations/global/claudeOrganization/invoke/v1/organizations/workspaces/$WORKSPACE_ID \
    -H 'anthropic-version: 2026-10-21' \
    -H "Authorization: Bearer $(gcloud auth application-default print-access-token)"
```